**Setting up and managing a memory store in the Claude API beta**

Memories in the Claude API beta belong to a memory store, which is made by calling `POST /v1/memory_stores`. A `GET` on `/v1/memory_stores` lists the stores. With a store's ID, `GET /v1/memory_stores/{memory_store_id}` retrieves it, `POST` on that path updates it, and `DELETE` on that path deletes it. To archive a store, the call is `POST /v1/memory_stores/{memory_store_id}/archive`. The beta reference names them Create, Retrieve, Update, Delete and Archive a Memory Store, plus List Memory Stores.